**Mocks usually just hand back canned data, right? So for Claude tests in Rust I'd still need something separate to inspect what my code sent?**

No, the mock in the Anthropic Rust SDK (in beta) does both jobs. Turn on the `test-util` Cargo feature and use `MockHttpClient` from `anthropic::transport::mock`. It serves responses that you queue, and it records the requests so that you can check them, without calling the real Claude API.

```rust
let api = MockHttpClient::new();
api.push_message(Message::mock("Hi!"));

let message = api.client().messages().create(params).await?;

assert_eq!(message.text(), "Hi!");
assert_eq!(api.last_request().json()["max_tokens"], 1024);
```

`push_message()` queues the reply, and `api.client()` gives you the client to call. Afterward, `api.last_request().json()` shows the outgoing request as JSON. The last assertion assumes that `params` was built with `.max_tokens(1024)`.